**Q: All three required fields are in my Claude API request, I triple-checked. Still a 400. How?**

Having `model`, `max_tokens` and `messages` present is not enough if their contents are wrong. Three other problems return the same 400 `invalid_request_error`. The body may be malformed JSON. A parameter may have the wrong type, such as a string where an integer is expected, so check that `max_tokens` is sent as a positive integer and not as quoted text. Or `messages` may be an empty array, which is rejected even though the key exists. The `error.message` field in the response body carries the explanation. None of these is retryable, so correct the request before sending it again.